A piano-tuning scheduler uses Claude to write visit summaries, and its developer has been refreshing a settings page for days, hoping that a pending sign-off will flip. He doesn't know whom to nudge.

On Claude Platform, approval of a user profile that covers a whole application under Enterprise Frontier Safeguards (EFS) runs through people at Anthropic. The Anthropic account team is the contact for both stages: asking for the approval in the first place, and following up on a request that is already in.

His company is small and has never been assigned an account team. In that case the contact is the Anthropic sales team, at https://claude.com/contact-sales. He writes there about the pending approval and keeps real traffic off the setup until the profile is approved and test requests have put new objects in his bucket.